**Rate limit for plugin archive downloads? Per key?**

It's counted per organization. The Plugins API's Download Plugin Version Archive endpoint (`GET /v1/organizations/plugins/{plugin_id}/versions/{version}/content`, for Claude Enterprise organizations) allows 300 requests per minute for the organization the key was created in. When the key has no organization of its own, the parent organization is the one counted. Downloads don't get a separate allowance either: all Plugins API `GET` requests and validation requests share those 300 requests per minute, so other Plugins API reads running at the same time draw on the limit your downloads use.